**Memory store operations in Claude Managed Agents**

A memory store is the beta Claude Managed Agents resource that lets an agent carry information across sessions. The store itself supports six operations: `create`, `retrieve`, `update`, `list`, `archive`, and `delete`. Of these, `list` returns the stores in the workspace, `archive` makes a store read-only with no way back, and `delete` permanently removes a store together with its memories and versions.